# Briefing: encoded tool names and scopes in role permissions

**Subject.** The `anthropic_rbac_role_permissions` data source of the Anthropic Terraform provider (public beta) lists an RBAC role's permissions. Two of the identifier fields it returns can appear in an encoded form.

**Which fields are affected.** Each permission's `resource` object carries identifiers that depend on its kind. An `organization` resource has `organization_id`, a UUID. A `connector` resource has `connector_id`, and `all_connectors` has no fields. The remaining kinds add a second field beside `connector_id`: `tool_name` for `connector_tool` and `scope` for `connector_scope`. The encoding rule is documented for those two added fields.

**What the fields mean.** `tool_name` is the published name of the connector tool that the permission covers, and its row carries a tool-access action, either `use` or `always_allow`. `scope` is an OAuth scope, and its row carries the action `grant`, which says the role may receive that scope when tokens are minted for the connector.

**The rule.** Encoding happens on the server when either of two conditions holds: the value contains characters outside `[a-zA-Z0-9_-]`, or it collides with a reserved form. The value then appears as `{prefix}_{32-hex}`. For a tool name, this is a shortened readable prefix followed by a hash. The encoded form is stable, but the published tool name cannot be recovered from it.

**How often scopes are encoded.** The same rule governs `scope`. OAuth scopes routinely contain `:` and `/`, and both characters fall outside the permitted set, so most scopes appear encoded. Anyone reading `connector_scope` rows should expect the `{prefix}_{32-hex}` form more often than the literal scope string.